**Having Anthropic bill for Claude usage in a partner product**

Customers can have Anthropic bill them for the Claude usage that occurs inside a partner's enterprise app-building platform by linking their Claude Platform organization there. The option is open if that organization is billed directly by Anthropic. This arrangement is called linked billing and is in beta, and the Claude Marketplace listing for Major states that Major supports it.